**Fixing a rejected $25 agent cap**

A request to cap a Claude Managed Agents (beta) session with `"25.00"` fails because the decimal point isn't allowed. Replace it with `"2500"`, which is the same $25 in whole US cents. Keep the quotation marks, since a string shields the value from float rounding, and check that it is above zero with no leading zeros. These rules apply to `amount` in the budget's `max_list_cost` object.